**Approval behavior for a personal Microsoft account in chat**

The Microsoft 365 connector treats reading and writing differently when a personal Microsoft account is connected to Claude. Searching and reading run without a prompt. In chat, Claude asks before it sends, creates, changes, moves or deletes anything, provided you aren't in "Automatically approve" or "Skip all approvals" mode. Each tool can be adjusted individually under Tool permissions. Personal accounts are available on Free, Pro, Max and Ultra plans.